**Minutes: architecture meeting on multi-model ideas for a Claude app**

*Purpose.* The group screened four proposals for cutting the cost of a Claude-powered app by involving a second model. "Lead" means the strong model, and "executor" means the model that does the work. Passing this screen earns only a task-shape preflight, the check that precedes any multi-model topology in an eval-driven cost search.

**Item 1: a cheap model gathers notes for the lead.** Declined. The proposal adds a helper while the lead keeps working, and cheap tokens pay only by substitution, when the cheap model takes over the work. The group noted that a strong lead spends roughly an order of magnitude in its own tokens consuming such help.

**Item 2: a workflow that must execute on a non-Claude model.** Approved for preflight, with a condition. Where the executor is constrained to be non-Claude or cheap, the design that can pay is one plan call by the strong model up front and zero interaction once the run begins. The draft's mid-run check-ins were struck.

**Item 3: an advisor model for a weak executor.** Held. The exception covers an executor that is genuinely weak, and the owner was asked to show that from eval scores. Advisors pay below the lead's tier, with a floor.

**Item 4: a generation task whose output file can be inspected.** Approved for preflight. A visible, checkable artifact is a documented exception because verification transfers from one model to another. Capability does not transfer, so the proposal may not assume that the weaker model inherits the stronger one's skill.

*Action.* Owners of items 2 and 4 will compare their designs with the best single-model effort settings on the app's own eval.